A long approval link stuffed with `scope`, `code_challenge` and connection settings is not how Claude Platform OAuth (beta) works. Those values are posted beforehand to `https://auth.claude.com/v1/oauth/par`, the pushed authorization request endpoint. The link to `https://auth.claude.com/oauth/authorize` holds the app's `client_id` plus one value from that earlier call, and nothing more. The value arrives in the HTTP 201 response next to `expires_in`, and its name is `request_uri`.